An enrollment link is created by a Claude Platform vendor for an end customer's user profile, and the end customer (the vendor's customer) uses it to apply to Anthropic for zero data retention (ZDR) on Covered Models. Only an admin of the customer's Anthropic organization can apply. A customer with no organization creates one from the link. If Anthropic already approved the customer, it links the user profile and doesn't apply again.